Minutes rather than days is how long it took Shopify staff to create internal applications, Anthropic's case study on Shopify reported, and the builders included non-engineers as well as engineers. People without a front-end development role produced professional interfaces and workflows that had earlier called for specialized expertise. The tool Shopify employees used to build and deploy these internal tools was Claude Code.